An HTTP status and an error type describe a failed Claude API request, and some responses add an error code inside `error.details`, under `error_code`. Since only some errors include it, code can't count on its presence. A Python handler (latest Anthropic SDK) that catches `anthropic.APIStatusError` gets the status from `e.status_code`, the type from `e.type`, the full details object from `e.details` and the code itself from `e.error_code`.

```python
client = anthropic.Anthropic()

try:
    client.messages.create(
        model="claude-opus-5-6",
        max_tokens=1024,
        messages=[{"role": "user", "content": "Explain recursion"}],
    )
except anthropic.APIStatusError as e:
    print(e.status_code, e.type, e.error_code, e.details)
```